**What Spotify learned from building Honk**

Honk, Spotify's background coding agent running on the Agent SDK, taught the company something about standardization. Spotify learned that "the same standardization that makes teams effective makes agents effective too," in the words of the description of its Code with Claude session. Niklas Gustavsson, Chief Architect & VP of Engineering at Spotify, presented this lesson in London.